Generating a status report and making it readable turned out to be different problems for Anthropic's CI team. Engineer Sachin Malhotra observed in August 2026 that Claude can write a report-generating skill in one shot, while readability comes from the taste of a particular team, since the work is "human communication, not plumbing." The team learned this by revising the format several times for its cross-incident status agent, ci-weather.